**Nothing stored at rest for a cached Claude prefix**

No cached content is written to storage at rest when a Claude API prompt is cached. What exists is held in memory: key-value (KV) cache representations plus cryptographic hashes. Raw prompt and response text is not stored by Anthropic either, unless the model in use has its own data retention requirements, the law requires it, or it is needed to combat misuse. Prompt caching is ZDR (zero data retention) eligible whether it is enabled automatically or through explicit breakpoints, subject to restrictions for Covered Models.